**Q: I'm new to this, and everyone seems to be wiring two Claude models together. Should I start there to balance cost and quality?**

Start with one model. On the Claude Platform, the first step is an effort sweep: run your tasks on the model you use now at different effort levels, such as `low`, `medium` and `high`, and record score and spend for each. Most workloads end at this step.

If the sweep shows a gap that your current model can't close, the next thing to price is the stronger model running alone at low effort. A second model comes after both checks, and a pairing is worth building only if it beats the single model's whole curve of score against spend.